`credential_read_only` is the error code that the Claude Tag API returns, with status `400`, when a request tries to update or delete a Bundle credential whose `read_only` field is `true`. Reading such a credential still works, so `GET` requests return it as usual. Any change or deletion has to be made by a person in claude.ai. The Claude Tag API is in beta and is available to Claude Enterprise organizations only.